Tomás builds websites for local restaurants. He keeps a sticky note listing which Claude Code actions he always approves, which he wants to look at first, and which he always refuses, and he answers each prompt by hand from that note.

Claude Code's `permissions` setting holds that same list. It is an object that sorts tool uses into three groups: those Claude may perform without asking, those that raise a prompt, and those that are blocked. It also sets the permission mode that new sessions begin in. The object is unset by default and is accepted in any settings file: user (`~/.claude/settings.json`), project (`.claude/settings.json`), local (`.claude/settings.local.json`) or managed.

```json
{
  "permissions": {
    "allow": ["Bash(npm run *)"],
    "ask": ["Bash(git push *)"],
    "deny": ["Read(./.env)"],
    "defaultMode": "acceptEdits"
  }
}
```